An API described in Swagger 2.0 does not need manual conversion before use in a Falcon Foundry app built with Claude, because the spec is changed to OpenAPI 3.0 automatically via `npx swagger2openapi`. That route depends on Node.js and involves a network call to the npm registry. The automatic conversion is a feature of the CrowdStrike Falcon Foundry plugin.